**Q: I added a community skill through the Legal Builder Hub and now I want it gone completely. Is there a command for that?**

Yes. The Legal Builder Hub plugin, part of Anthropic's claude-for-legal GitHub repository, includes an `uninstall` skill, invoked as `/uninstall`. Its job is to remove a community skill that was installed via the hub, and it takes one argument, the skill name. It is meant for cases where you want the skill fully removed, which you might phrase as "uninstall [skill]" or "remove this skill". That sets it apart from disabling, which stops a skill without deleting it. The skill's own description says it confirms before deleting files, refuses to touch first-party plugin skills, and logs every action.